**`isYounger`: the comparison in the supersession election**

`isYounger` tells an MCP App widget whether a sibling copy in the Claude conversation is newer than itself. It looks at the server's `createdAt` timestamp, stored as `orderKey`, then at the `seq` counter, and last at the instance ID, which makes the result deterministic. At each step the greater value is younger. The `seq` step counts only if both widgets have a `seq` and the values differ. In TypeScript:

```ts
function isYounger(other: { orderKey: number; seq?: number; instanceId: string }) {
  if (other.orderKey !== orderKey) return other.orderKey > orderKey!;
  if (other.seq != null && seq != null && other.seq !== seq) return other.seq > seq;
  return String(other.instanceId) > String(instanceId);
}
```